**How do I pass an "index last refreshed" note with my tool's hits?**

*Hey all! My search tool returns `search_result` blocks to Claude, and I'd love to add a line about data freshness. Can I tack a text block on the end?*

Not as a sibling block. In the Claude Messages API, a `tool_result` holding search results can't also hold a standalone `text` block, and mixing them returns a validation error. Nest the note in one result's own `content` array:

```json
{
  "type": "search_result",
  "source": "https://docs.company.com/pricing",
  "title": "Pricing Plans",
  "content": [
    { "type": "text", "text": "Starter costs $10 per user per month." },
    { "type": "text", "text": "Note: this index was last refreshed on Monday." }
  ],
  "citations": { "enabled": true }
}
```

Placed there, the note becomes citable like the rest of that result's text.